`x-tenant-id` is an example of a header that tells self-hosted Claude Managed Agents deployments apart at a model gateway. You place the header under `inference.headers` and give it a different value in each deployment; another header name can serve as well. The model gateway is one of the services where separate deployments need to stay separate. A secret manager is another: if your deployments use one, keep each deployment's secrets apart from those of the others.